**Q: We accepted the Enterprise Frontier Safeguards terms for Claude Models on Google Cloud (Anthropic managed), but we still have no access. Is there another requirement?**

Yes. Enterprise Frontier Safeguards (EFS, in beta) needs two things before access is granted: accepted terms, and a record held by Anthropic stating that your organization doesn't process protected health information (PHI). When the Verification Portal raises the PHI question, work through its prompts. When it never asks, request that your Anthropic account team add the record. That record has a consequence: it rules out HIPAA readiness for the organization. One exception applies. A company holding both a Business Associate Agreement with Anthropic and Legacy Zero Data Retention should skip this confirmation for its current organization and use a new one.